A chess coaching site added account creation inside its Claude connector last month. Now a support email arrives: a player who joined that way opens the site's login page and finds only email and password fields, and she never set a password.

The fix is a Claude sign-in button placed next to the other options on the login page. People who sign up with Claude have no password with the product, so that button is how they return. The other options should stay, since some people never see the **Continue with Claude** dialog box when they add the connector, and the page has to keep working for them. The developer should also plan for players who lose access to Claude. Signing in with Claude is a Beta Service, so its endpoints, parameters, and behavior can change.